**Q: Allowed characters in an MCP `x-mcp-header` value?**

SEP-2243 (Model Context Protocol proposal, created 2026-02-04, status Final) sets three rules for the text of that value, which becomes the `{name}` part of the HTTP header `Mcp-Param-{name}` on the Streamable HTTP transport. It MUST NOT be empty. It MUST match HTTP field-name token syntax, written `1*tchar` and defined in RFC 9110 Section 5.1. It MUST NOT contain control characters, including carriage return (`\r`) or line feed (`\n`).

`Region` and `TenantId` both satisfy these rules, while `""` does not. A Streamable HTTP client MUST exclude a tool with a violating value from the `tools/list` result. Later protocol changes appear in the current MCP specification, not in SEP-2243.